A QA team's agent triages bugs and files tracker issues. Its Python backend needs two handlers behind a lead's buttons: one that lets a paused action proceed, and one that refuses it and points the agent to the right project.

In Claude Managed Agents (beta), both send a `user.tool_confirmation` event through the Python SDK's `client.beta.sessions.events.send`. The first argument is the session ID, and `tool_use_id` is the ID of a tool-use event whose `evaluated_permission` is `ask`.

```python
# Allow the tool to run
client.beta.sessions.events.send(
    "sesn_011CZkZAtmR3yMPDzynEDxu7",
    events=[
        {
            "type": "user.tool_confirmation",
            "tool_use_id": "sevt_011CZkZbMpR8aS3Wtv5Yq2Ln",
            "result": "allow",
        },
    ],
)

# Deny another call with an explanation
client.beta.sessions.events.send(
    "sesn_011CZkZAtmR3yMPDzynEDxu7",
    events=[
        {
            "type": "user.tool_confirmation",
            "tool_use_id": "sevt_011CZkZcNqT9bT4Xuw6Zr3Mo",
            "result": "deny",
            "deny_message": "Do not create issues in the production project. Use the staging project.",
        },
    ],
)
```

The denied call does not run, and the agent receives the `deny_message` in a tool result saying that the call was rejected.